# Decision guide: acting on `active`, `failed` and `suspended` storage statuses

The Claude API's Google-managed data controls (beta) include a customer-owned storage control: the end customer's Cloud Storage bucket that is set for each region for Claude on Google Cloud's Agent Platform. While the control is enabled, `storage.status` maps region codes to status objects. Besides `not_configured` (no bucket is set) and `pending` (the region is verifying the bucket), three statuses are possible, and each one calls for a different response.

| `type` | What it means | What to do |
|---|---|---|
| `active` | The configured bucket passed verification, and the region applies it. | Read `effective_bucket`, `failed_checks` and `validated_at`, which the status object carries. |
| `failed` | The region stopped retrying verification before the configured bucket passed. | Read `failed_checks`, then send the region a bucket again. |
| `suspended` | Anthropic has withdrawn or paused its approval of customer-owned storage for this user profile. | Treat the storage control as not applied in that region. |

**Choosing between `failed` and `suspended` handling.** A `failed` status (`BetaGoogleManagedStorageRegionFailed`) is about the bucket's verification. Its `failed_checks` array holds the checks that did not pass in the last reported attempt. Verification restarts when the region is sent a bucket, and resending the bucket that is already configured is enough.

A `suspended` status (`BetaGoogleManagedStorageRegionSuspended`) is about Anthropic's approval for the profile. Its object holds only `type` and `effective_bucket`, so it has no failed checks to read.

**Confirming success.** Of these three statuses, `active` (`BetaGoogleManagedStorageRegionActive`) is the one that states that the configured bucket passed verification and is applied by the region.